`SKILL.md`, then `style_guide.md` and `validate_notebook.py`, then whichever repository files the task involves: that is the order of `read` tool calls when a `claude-sonnet-5-5` agent in the Claude Managed Agents beta audits a notebook with the `cookbook-audit` skill from `anthropics/claude-cookbooks`. The agent opens the skill's instructions first, reads the style guide, runs the script and scores against the rubric, with no audit method of its own making. This pattern, available for skills in GitHub repositories mounted on `anthropic_cloud` environments, is called the read-then-follow protocol.